**Q: First time doing this. I've been asked to connect Claude Desktop (third-party inference) to Box. Where do I start, and what address should Box send people back to after they log in?**

Start in Box rather than in Claude. A Box admin opens the Box Admin Console and creates integration credentials for the Box MCP server, following Box's remote MCP server guide at https://developer.box.com/guides/box-mcp/remote. The address you're asking about is the redirect URI, and it should be:

```
http://127.0.0.1:53280/callback
```

Box then generates a client ID and a client secret, and you need to copy both. With the Enterprise Admin Console setup, the client ID goes into the **Client ID** field of the Box server entry, and the client secret is supplied by a helper script installed on each Claude Desktop device.